**Q: Enterprise Grid, channel shared across two of our workspaces, one guest in it, Full access. How do I get Claude Tag to use a federated connection there?**

Attach the connection's bundle to the **Slack** page. That is the placement for a channel shared across workspaces in your Enterprise Grid, but not with another company, that has a guest while **How should Claude work in channels with guests** is set to **Full access**. Then tell Claude about the connection in the **Slack** page's custom instructions.

Note the reach of this choice: a bundle attached to the **Slack** page also applies in other channels. And wherever Claude can use the connection, it can use it for anyone it answers there, the guest included.